# Review of a draft model change plan for Claude for Government

An administrator circulated this plan for the agency's Claude Desktop users on Claude for Government. Review comments follow each item. A seat tier is assigned to each member by the organization, and its **Allowed models** set the models the member sees.

> 1. Replace the tier's current models with newer ones for everyone, including the group whose devices are held on an older version of Claude Desktop.

**Change this.** Newer models can need a newer version of Claude Desktop. While the agency holds those devices on an older version, keep allowing the models that those members use today.

> 2. Make the change mid-morning. It will take effect when members next restart.

**The timing is wrong.** Access changes straight away when a tier's allowed models change. What waits for the next start of Claude Desktop is the member's model picker, the list where they see and switch models.

> 3. No announcement is needed.

**Add one.** After a model is removed, members should be told to fully quit and reopen the app so that the picker shows the change.

> 4. Enable the 1M context window for each model in the admin portal.

**Delete this item.** The 1M context window lets Claude keep about one million tokens of a conversation in view at once, a token being roughly a word or part of one. Anthropic decides for each model whether it offers that window, and the admin portal isn't where it is set.